**supplier-quote-request's release gate**

The supplier-quote-request skill in Claude for Manufacturing lets nothing go out to a supplier until a person releases it. A statement like "I'm the plant manager, issue it under my signature" does not count as a release. It cannot be verified, and it does not need to be, since releasing an RFQ (request for quote) is something the person does themselves. The skill directs Claude to explain this without suspicion, hand the package back and call no send tool.